**What makes a prototype prompt work well in Claude Cowork?**

*I'd like to write my own wording for asking Cowork to build a clickable prototype. Which ingredients should I keep so I don't end up with made-up widgets and filler text?*

Keep three instructions and one input. First, limit Claude to your own materials, so no UI is invented and everything maps to the real library. Second, describe what each interaction should do, so clicking actually moves and users test a flow, not pictures. Third, ask for realistic sample content in place of lorem ipsum, so screens read like the product. The input is your source files: give them to Claude Cowork directly, and your tokens and CSS ship into the prototype unchanged.